**Handover note: what your AWS account shows after the EFS Terraform apply**

To the cloud administrator who holds the Amazon S3 bucket for Enterprise Frontier Safeguards (EFS) on Claude Platform:

Apply only the Terraform file that the **Connect storage** dialog box provides. Anthropic also publishes a seven-role copy, but that copy exists for review and is not the one to run.

The apply ends with eleven outputs. Four of them describe the storage and the file itself:

- `BucketName` is the bucket.
- `BucketRegion` is the region that the bucket and its KMS key share.
- `KeyArn` identifies the KMS key that encrypts the bucket.
- `TemplateVersion` tells you which version of the file you applied.

The other seven are IAM role ARNs, one per role: `IngestRoleArn`, `ReadRoleArn`, `MaintenanceRoleArn`, `MediaErasureRoleArn`, `VerifyRoleArn`, `TranscriptsRoleArn` and `ReviewRoleArn`. The description of `VerifyRoleArn` calls it "the verifier role."

In IAM, all seven role names follow one pattern, `anthropic-efs-<role_digest>-<role>`, although two separate resources create them. `aws_iam_role.anthropic` makes the five roles for retained data, and `aws_iam_role.transcripts_and_review` makes the remaining two. The second resource lists the bucket policy and the first resource in `depends_on`. A destroy aimed at the five therefore takes the transcripts and review roles with it.

Inline policy names are less uniform than role names. With a bucket called `northwind-retention`, you would find `anthropic-efs-transcripts-northwind-retention` on the transcripts role and `anthropic-efs-review-northwind-retention` on the review role. The policies `anthropic-media-erasure` and `anthropic-verify` keep the same names whatever the bucket is called.